**Q: Zoom REST API: any way to see how much rate limit I have left?**

Yes, read it from the response headers. The REST API common-errors reference in the partner-built Zoom plugin for Claude points to two of them for checking rate-limit status: `X-RateLimit-Remaining` and `X-RateLimit-Type`. Its example pulls both from a `fetch` response and prints them together:

```javascript
const remaining = response.headers.get('X-RateLimit-Remaining');
const type = response.headers.get('X-RateLimit-Type');

console.log(`Rate limit remaining: ${remaining} (${type})`);
```

The reference presents this check alongside its handling of 429 Too Many Requests, the status Zoom returns when a rate limit is exceeded. Its troubleshooting checklist also includes monitoring `X-RateLimit-Remaining` as a diagnostic step.